Overriding an AI agent is an expected part of working with it, and users should be told so; an override does not signal that something has gone wrong. Staff also need to learn the agent's scope, meaning both what it does and what it does not do, along with how to escalate and how to perform an override. Anthropic's forward deployed engineers set out these training needs in step 12, Plan the rollout, of their playbook for bringing enterprise agents into production.